A developer building a booking page for a financial coaching practice needs each booking to schedule a Zoom call for the chosen coach and to show that coach's schedule. She first looks among the `/meetings/{meetingId}` paths, but in the Zoom Meetings API, meetings are created and listed under a user. The endpoint inventory in the partner-built Zoom plugin for Claude (`anthropics/knowledge-work-plugins`) shows three such operations:

```
POST /users/{userId}/meetings
GET  /users/{userId}/meetings
GET  /users/{userId}/upcoming_meetings
```

With the coach's ID as `{userId}`, the `POST` creates a meeting (operation ID `meetingCreate`). A `GET` on the same path lists meetings (`meetings`), and the `upcoming_meetings` path lists upcoming ones (`listUpcomingMeeting`). The base URL is `https://api.zoom.us/v2`. Scope names are often granular, so she should verify them on each Zoom API Hub operation page.